**Why did a session's product label change between syncs?**

*Last week a Compliance API local session had `product_surface` of `office_agents`. Today the same `id` shows `office_agents/google_docs`. I thought that field was set once.*

It isn't fixed. `product_surface`, the field naming the product behind a local session in a Claude Enterprise organization, is taken from the session's most recent activity, so it can differ between reads.

Your case matches the arrival of the Google values. The API began recording `office_agents/google_docs`, `office_agents/google_sheets`, and `office_agents/google_slides` on October 5, 2026. A Google add-in session last active on or before that day can carry the bare `office_agents` value. Once the user works in that session again, it changes to the matching Google value. Overwrite your stored value each time you re-fetch the session.